**A Pro subscriber can't get workflows to start**

Lucas, a freelance mobile developer on the Pro plan, watched a friend have Claude Code write a workflow that put several agents on one task. On his own machine the feature is off, and he wonders whether to reinstall.

The cause is his plan's default. These are dynamic workflows, governed per person by the `enableWorkflows` setting. It's unset by default, which means workflows are on unless you're on the Pro plan, where they're off.

The key is a Boolean allowed in any settings file: `true` turns dynamic workflows on for you, and `false` turns them off. Lucas adds this to `~/.claude/settings.json`:

```json
{
  "enableWorkflows": true
}
```

This works only while nothing else turns workflows off. `disableWorkflows`, an organization's workflows policy, and the `CLAUDE_CODE_DISABLE_WORKFLOWS` environment variable all win over `true`.